**Will editing my roster wipe out the advisor?**

*My Claude Managed Agents agent uses `multiagent_20261001` with an advisor. I need to update its subagent settings. Must I repeat the `advisor` member every time to keep it?*

No. On an agent that already has the `multiagent_20261001` type, an update that leaves `advisor` out keeps the advisor as it is. The flip side is that omission can't be used to remove it. Turning it off takes an explicit value in the update:

```python
multiagent={
    "type": "multiagent_20261001",
    "advisor": {"type": "disabled"},
}
```

This applies only to agents already on that type. Sending the block to an agent still on the older `coordinator` type changes its type, which replaces the whole block and drops its `agents` list. Agent updates are part of the Managed Agents beta.